**16,384 characters for an MCP tool description**

An MCP server author with a long tool description needs to know where Claude Code truncates it. The cutoff became 16,384 characters in version 2.1.295, released on October 8, 2026, where it had earlier been 2,048. Text past that length is still cut off. The figure applies to one loading path only: the MCP tool descriptions that the model loads through tool search.